Uber needs to protect customer data, trade secrets and other proprietary information, and Anthropic aims to prevent misuse of its frontier models. Philip Martin, Uber's CISO (Chief Information Security Officer), said in an October 13, 2026 Anthropic interview that the two aims can be balanced: safeguards operate, yet Anthropic cannot access Uber's data unless Uber gives permission. The offering he credited with striking this balance, and one Uber worked on with Anthropic's team, is Enterprise Frontier Safeguards.